Before a Python tool-use loop can run Claude's parallel tool calls, it needs all of them, since the Messages API rejects a request in which some calls never received a result. One response may contain several calls, so reading the first block is not enough. A list comprehension over `resp.content`, where `resp` is the response, keeps each block whose `type` is `tool_use`:

```python
calls = [b for b in resp.content if b.type == "tool_use"]
```